**Q: What productivity numbers can I get for each developer using Claude Code? Commits, PRs, that sort of thing?**

Look at the `core_metrics` object in each record of the Claude Code Usage Report, returned by the Claude API's beta endpoint `GET /v1/organizations/usage_report/claude_code`:

```json
"core_metrics": {
  "commits_by_claude_code": 8,
  "lines_of_code": {
    "added": 342,
    "removed": 128
  },
  "num_sessions": 15,
  "pull_requests_by_claude_code": 2
}
```

`commits_by_claude_code` counts git commits created through Claude Code's commit functionality, and `pull_requests_by_claude_code` counts pull requests created through its PR functionality. `num_sessions` is the number of distinct Claude Code sessions initiated by the record's actor, meaning the user or API key behind the activity. Under `lines_of_code`, `added` and `removed` are the total lines that Claude Code added and removed across all files.